"How was this model tested for safety before it shipped?" A colleague asks this during a design review for an overnight code-refactoring agent that will run on Claude Opus 5.6 (`claude-opus-5-6`). The developer has prices and token limits to hand, plus a few secondhand blog summaries, but nothing that answers the question.

The document to bring is the system card. For Claude Opus 5.6, it records the safety evaluations and the deployment decisions for the model, and it is published on anthropic.com at https://www.anthropic.com/document/claude-opus-5-6-sonnet-5-6-system-card. It is a different resource from the announcement, which is the launch post for the model released on December 21, 2026, found at https://www.anthropic.com/claude-opus-5-6-and-sonnet-5-6. For a question about evaluations and deployment decisions, the developer links the system card in the review notes.